A real-estate startup wants an assistant that unzips bundles of listing photos, renames the files and writes a summary sheet. The developer understands how to prompt Claude but cannot tell which machine the unzip command would actually run on.

Claude Managed Agents, which is in beta, answers this with an environment. The environment determines where an agent's tools and code run, and they always run in a sandbox: an isolated workspace, such as a container, in which the agent executes commands and handles files. The developer picks one of two kinds. In a cloud environment, Anthropic runs the sandbox. In a self-hosted sandbox, the startup runs it on its own infrastructure. The photo assistant's tools have no need to run on company machines, so the cloud environment, which is the default, fits.